Thinking a value had been forgotten, the developer of a comic-shop pull-list app pasted his long secret string straight into `docker-compose.yaml`. Nothing was missing in the first place.

He is following the quickstart for MCP tunnels, a research preview on Claude Platform that lets Claude call a private MCP server. Its Compose file names the tunnel's token for the `cloudflared` service and writes no value:

```yaml
  cloudflared:
    environment:
      - TUNNEL_TOKEN
```

The token, copied from the tunnel's **Connection** section in the Claude Console, is set in the shell before the containers are started. On macOS or Linux:

```bash
export TUNNEL_TOKEN='eyJ...'
```

In Windows PowerShell:

```powershell
$env:TUNNEL_TOKEN = "eyJ..."
```

He can restore the bare `- TUNNEL_TOKEN` line and set the variable in his terminal before running `docker compose up -d`.